**Start point of the Claude prompt cache clock**

The TTL clock of a Claude API prompt cache entry begins running at the start of the request that writes or reads the entry. The end of the response plays no part in the measurement. Time spent generating output therefore uses up part of the lifetime, and the window in which a follow-up request can reuse the entry equals the lifetime minus the generation time. With the 5-minute TTL, a response that takes two minutes to generate leaves about three minutes once it finishes.